**Model-controlled tools in MCP**

"Model-controlled" is the term that the Model Context Protocol (MCP) specification, version 2026-07-28, uses for the design of tools, the operations that servers expose to language models. It means the model can discover tools and invoke them automatically, guided by its understanding of the context and by the user's prompts. The term describes a design intent and imposes no interface: MCP mandates no specific user interaction model, and an implementation may present tools through whatever interface pattern suits its needs.